**Cross-checking many sources in the background**

Some tasks break into a large number of pieces, such as comparing many sources against each other or going through hundreds of documents. Claude Managed Agents, currently in beta, can spread that work over many agents that operate at the same time, phase by phase, with their outputs combined by a program the agent wrote. The server executes the program in the background, so the agent is free to continue or to finish its turn. This capability is called dynamic workflows. It depends on the `multiagent_20261001` type, unavailable on Amazon Bedrock.